A finance director reviewing a proposal to update an old system sees only modest savings and asks why the company should bother.

Anthropic's forward deployed engineers take up this question in "How to prepare for AI-driven code modernization projects" (September 2026). Modernizing legacy systems can reduce ongoing maintenance and operational costs, but in their experience cost reduction has not been the driving goal of most modernization projects. They write that "Risk reduction is often the most important modernization benefit," and they advise considering the risk of not doing the modernization when debating whether to go ahead. Their example is a system carrying unpatched vulnerabilities, which can mean a cyber breach or an outage severe enough to put the business itself at risk. An unsupported runtime, or a shrinking pool of engineers who understand the system, makes that risk worse.